**Briefing: the Codacy plugin for Claude Code**

Codacy is a plugin listed in the Claude marketplace. Its listing describes it as "Codacy skills for Claude Code: query issues, enrich code reviews, and configure Codacy for your project." The plugin includes six skills, each named and described separately:

- codacy-analysis-cli
- codacy-cloud-cli
- codacy-code-review
- configure-codacy
- configure-codacy-cloud
- setup-coverage

The goal of enriching code reviews belongs to codacy-code-review. This skill adds Codacy data to the review of a pull request (PR), and the data is of four kinds: quality issues, security findings, coverage and duplication. According to its description, the skill should be used whenever the user asks to review a PR or to check what a pull request introduced.

Coverage, meaning how much of the code the tests exercise, is also the subject of a second skill. The setup-coverage skill sets up test coverage reporting in a repository and configures the upload of that coverage to Codacy. It begins with detection, looking for testing frameworks, CI/CD pipelines and coverage gaps. After that it adds the missing pieces needed to generate coverage and upload it.

The two skills therefore handle coverage at different points. In setup-coverage, the work is getting a repository to produce coverage and send it to Codacy. In codacy-code-review, coverage is one of the four kinds of Codacy data brought into a pull request review.